**Q: One library in my claude-code-playground entry is GPL-licensed. My understanding is that I need to call that out when I submit. Correct?**

Correct. The pre-flight checklist in anthropics/claude-code-playground, `_template/PREFLIGHT.md`, expects every license in an entry's Dependencies table to be permissive, meaning MIT, Apache-2.0, BSD, ISC or similar. Anything else must be flagged in the pull request for review, and the checklist lists GPL, AGPL, non-commercial licenses, custom terms and unclear licensing as examples. The Dependencies table is part of the entry's README, laid out in `_template/README.md`. It has to be filled in for every runtime dependency and every build dependency, so build tools need rows as well. An entry without dependencies writes "None" there.